**I'm estimating input costs for a long agent session. On the request where a one-turn reminder drops out, how much of the conversation gets reprocessed?**

As little as one assistant turn, depending on where the breakpoint sits. In the Claude Messages API, a turn-scoped system message (`clear_at: "next_user_message"`, beta header `mid-conversation-system-clear-at-2026-08-21`) is cleared on the request that appends the next user message. On that request, a `cache_control` breakpoint on the turn that the reminder followed still matches, and so does any earlier breakpoint.

Take the order user turn A, reminder, assistant turn B, new user turn C. With the breakpoint on A, the prompt cache still matches through A, and B is the only earlier turn reprocessed, since it sits between the cleared message and C.